Security teams comparing endpoint detection and response (EDR) output across Mac, Windows and Linux machines can see the same analysis workload show up differently on each. In the Claude Science desktop app, the cause is its local sandbox: analysis code runs in isolation on the member's computer, and what host-level tools observe of it varies with the operating system. That standalone app is closed, with access having ended December 16, 2026, and January 8, 2027 for Enterprise customers.